**Which tokens get cheaper on a retry**

The owner of a catering-quote tool caches a long menu and price book. She has heard that refusals can be retried on another Claude model at a discount, so she budgets the refused call at zero and the retry at a flat low rate.

Both assumptions are too generous. Fallback credit, in beta on the Messages API under `fallback-credit-2026-07-01`, reprices one slice of the bill. When the retry carries the token from the refusal's `stop_details`, the part of the prompt that the first model read from its cache is billed at the cache read price on the fallback model, not written there again at the higher write price.

The refused request is still charged as usual, and so are the retry's other tokens. Her budget should list the refusal at full cost and discount only the cache-read portion, using the fallback model's own read price.